The Hardware Buddy BLE Protocol is the wire protocol that the Claude desktop apps speak over Bluetooth LE (BLE). It is documented in REFERENCE.md of the anthropics/claude-desktop-buddy repository on GitHub. Implementing it requires none of the code in that repository. A device qualifies if it can do two things: advertise the Nordic UART Service, the de-facto standard for serial over BLE, and parse newline-delimited JSON. An Arduino, an ESP32, an nRF52 and a Raspberry Pi with a BLE dongle are all listed as hardware that works.